A command-line assistant for data analysts prints answers as they stream. For long sessions, the developer wants older context summarized automatically, with a status line printed in place of the summary text.

Threshold compaction, in beta on the Claude Messages API, does the summarizing at a token threshold and emits a `compaction` block. In the Python SDK, its summary arrives in one `compaction_delta`, handled apart from `text_delta`:

```python
with client.beta.messages.stream(
    betas=["compact-2026-01-12"],
    model="claude-opus-5-6",
    max_tokens=16000,
    messages=messages,
    context_management={"edits": [{"type": "compact_20260112"}]},
) as stream:
    for event in stream:
        if event.type == "content_block_start":
            if event.content_block.type == "compaction":
                print("Compaction started...")
        elif event.type == "content_block_delta":
            delta = event.delta
            if delta.type == "compaction_delta":
                print(f"Compaction complete: {len(delta.content or '')} chars")
            elif delta.type == "text_delta":
                print(delta.text, end="", flush=True)

    message = stream.get_final_message()
    messages.append({"role": "assistant", "content": message.content})
```

The summary is in `delta.content`, and `or ''` guards against a missing value. Appending the final message's `content` passes the `compaction` block back on the next request.